Twenty-two tools, each with a name starting with `get_`, make up the tool list of a Kensho-built plugin for S&P Global data. The suffix `_from_identifiers` appears on most of them. Five names lack it: `get_latest`, `get_n_quarters_ago`, `get_transcript_from_key_dev_id`, `get_advisors_for_company_in_transactions` and `get_merger_info_from_transaction_id`. This tool set belongs to S&P - Deterministic Retrieval in the Claude marketplace.